For an Anthropic program to cover requests carrying an end customer's user profile ID, the customer's organization must be approved for it and the profile must be connected to that organization. Making the connection in the Verification Portal grants no approval by itself. One program asks for more. Its access levels are turned on by the end customer, one linked profile at a time, from the program's portal page, and each applies only where Anthropic permits it for the platform. That exception is the Cyber Verification Program.